A hobbyist named Tomás wants his home assistant app to offer both a calculator and a weather lookup. He assumes he must run two separate programs, one per function, and invent his own format for describing each.

One Model Context Protocol (MCP) server can offer both. When a client sends the `tools/list` request, the server answers with a `tools` array holding metadata about every available tool. The array format lets a server expose several tools at the same time while keeping clear boundaries between them.

Each object in the array includes four key fields: `name`, the tool's unique identifier; `title`, a display name for people; `description`, an explanation of what the tool does and when to use it; and `inputSchema`, a JSON Schema for its parameters. Tomás can return two entries, `calculator_arithmetic` and `weather_current`, each carrying those four fields.